**I've loaded our handbook and leave addenda into a Claude project. What should go in the instructions?**

A project's instructions, like its files, are used by each chat started in that project. This text works for an HR handbook project, with details changed to match your team:

```text
Answer only from the documents in this project. Quote the section you used, with its heading. Say which employee group and location each answer applies to, and say plainly when the documents don't cover something.

Keep the policy's own wording on entitlements ("may," "up to"). Do not recommend a decision about a person.
```

These lines ask Claude to stay within your documents, show where each answer came from, admit gaps, preserve the policy's exact terms on entitlements, and leave decisions about people with your team.